# Tutorial: streaming a two-toolset agent in TypeScript

You will give Claude Opus 5.6 a browser and a desktop in one run, using the beta browser and computer toolsets in the Anthropic TypeScript SDK. `MyBrowser` and `MyDesktop` are driver classes you supply, `backend` and `display` are what they operate, `urlPolicy` is your URL check, `confirm` approves or refuses calls, and `client` is the SDK client.

```typescript
const browser = new MyBrowser(backend, { urlPolicy });
const desktop = new MyDesktop(display, { confirm });
try {
  const runner = client.beta.messages.toolRunner({
    model: "claude-opus-5-6",
    max_tokens: 1024,
    tools: [browser, desktop],
    messages: [
      { role: "user", content: "Read the title of example.com and type it into the notes app." }
    ],
    stream: true,
    runToolsEagerly: true
  });
  for await (const stream of runner) {
    console.log(await stream.finalMessage());
  }
} finally {
  await Promise.all([browser.close(), desktop.close()]);
}
```

**Step 1: construct each instance.** The desktop gets no `urlPolicy`. The computer class accepts `configs`, `confirm` and `toolConfigs` and nothing more, whereas the browser class accepts the full set, including URL policy, file policy and the state report. A desktop driver that implements `type`, `key` or `hold_key` needs `confirm` unless `configs` turns those tools off.

**Step 2: register both.** With both objects in `tools`, the tool runner dispatches each call by its `toolset_name`, either `browser` or `computer`.

**Step 3: stream eagerly.** Pairing `stream: true` with `runToolsEagerly: true` lets a tool call begin while the response is still arriving. Python spells the flag `run_tools_eagerly=True`.

**Step 4: read results.** Each iteration yields a stream, and `await stream.finalMessage()` returns its completed message.

**Step 5: clean up.** The `finally` block closes both instances even when the loop throws.